**Q: I've got a dozen tools in my Python MCP server and each one repeats the same HTTP boilerplate. Is there a recommended way to clean that up?**

Move it into one function. The Python MCP server guide in Anthropic's mcp-builder skill says to extract common functionality into reusable functions, and its example is a helper for all API calls:

```python
async def _make_api_request(endpoint: str, method: str = "GET", **kwargs) -> dict:
    '''Reusable function for all API calls.'''
    async with httpx.AsyncClient() as client:
        response = await client.request(
            method,
            f"{API_BASE_URL}/{endpoint}",
            timeout=30.0,
            **kwargs
        )
        response.raise_for_status()
        return response.json()
```

The helper opens an `httpx.AsyncClient()`, sends the request to the endpoint appended to `API_BASE_URL` with `timeout=30.0`, calls `response.raise_for_status()`, and returns `response.json()`. The method defaults to "GET", and extra keyword arguments pass through to `client.request`.